Teams deciding where their Claude Managed Agents definitions should live are advised to keep both agents and environments in version-controlled files. Creation inside application code, for example through the beta calls of the Anthropic Java SDK, is reserved for cases that demand programmatic provisioning. The tool that syncs those files to the platform is the Anthropic CLI, `ant`, through its command `ant apply`.